**Limits of a hook's `"allow"` result**

`"allow"` is the result a Claude Code hook returns to skip the permission prompt and let a tool call proceed. Among the calls that still prompt despite it are these three kinds:

- MCP tools marked `requiresUserInteraction`
- reads from network paths
- connector tools your organization set to `ask`, in sessions where that setting reaches Claude Code